**We've been going through the Sprinto plugin for Claude area by area, and I haven't found the staff-related stuff yet. What's there for people and access?**

The Sprinto plugin's Claude marketplace listing names four tools in that area:

```
action__ACCESS_USER_REVIEW_ACTION
action__ADD_MANUAL_BG_CHECK
action__ADD_STAFF_ROLE
action__ADD_SYSTEM_GROUP_MEMBERSHIP
```

Judging from the names, `action__ACCESS_USER_REVIEW_ACTION` takes an action in a user access review, `action__ADD_MANUAL_BG_CHECK` adds a manual background check, `action__ADD_STAFF_ROLE` adds a staff role, and `action__ADD_SYSTEM_GROUP_MEMBERSHIP` adds a membership in a system group. People are one of the things the listing says Sprinto helps authorized organization users manage.